**Q: `created_by` on `anthropic_beta_bedrock_agent`: what's inside, and can I set it?**

It holds four nested attributes, and all four are read-only, so a configuration cannot set them. `anthropic_beta_bedrock_agent` is the Anthropic Terraform provider's resource for a Managed Agents agent on Amazon Bedrock, and its `created_by` attribute contains `iam_user_actor`, `person_actor`, `role_actor` and `root_user_actor`. Each describes a different kind of identity. `iam_user_actor` covers an IAM user, `person_actor` covers a person known to an identity provider, `role_actor` covers an IAM role, and `root_user_actor` covers the root user. The fields inside these four attributes are read-only strings as well, such as `arn` on `role_actor` or `issuer` on `person_actor`.